To get one label per ticket from a known set, a developer gives Claude both the set and the rule in the classification prompt. The rule says a request can have only a single intent and that Claude should pick the best-fitting one. The set, for example `Support, Feedback, Complaint`, `Order Tracking`, and `Refund/Exchange`, is written out explicitly inside `<intents>` tags.